**Windows fleet, Claude Code managed settings in the registry. Anything to check before moving to 2.1.331?**

Yes: the registry values themselves. Claude Code 2.1.331 changed how start-up works on Windows when managed settings live in the registry, and Anthropic's changelog advises checking those settings before you upgrade.

Two reasons are given. First, a policy under `HKLM` outranks `managed-settings.json`, so where both exist the registry policy wins. Second, a broken value can stop Claude Code from starting. Review what your `HKLM` policy contains and confirm that its values are valid before rolling the version out to your machines.